An operations engineer maintains a Python tool that summarizes vendor pages with Claude Haiku (`claude-haiku-5-5`). His code always grabs the first item of the reply and treats it as the summary, and on some runs that item turns out not to be the summary text.

A Claude API response from `client.messages.create` holds its content as blocks in `response.content`, and each block has a `type`. The response may start with a thinking block, so the first position is not guaranteed to hold text. The Claude Cookbook recipe for summarizing web pages selects blocks by type with the Anthropic Python library:

```python
response = client.messages.create(model="claude-haiku-5-5", max_tokens=2048, messages=messages)
summary = "".join(block.text for block in response.content if block.type == "text")
print(summary)
```

The condition `block.type == "text"` skips every block that is not text, and `"".join` combines the remaining ones into a single string. His tool then works whether or not a thinking block comes first.